**How to check a header row before a TRES Finance bulk transaction upload**

These steps apply the rules of tres-upload-tx-header-validation, a skill in the TRES Finance plugin for Claude Code, to the first line of a bulk transaction CSV.

1. **Look for snake_case.** Snake_case means lowercase words joined by underscores, the style of programmatic keys. The skill gives this row as the typical error and says that TRES rejects it:

```
year,month,day,time,wallet_address,third_party,network,direction,type,asset_identifier,amount,fiat_value,fiat_currency,hash,transfer_id,function_name,method_id
```

2. **Swap in the display names.** TRES wants human-readable labels. Write `Transaction Hash` where the file says `hash`, `Financial Action` where it says `type`, `Participating Wallet` where it says `third_party`, and `Organizational Wallet` where it says `wallet_address`.

3. **Compare each name character by character.** The 17 names must be used verbatim, which covers spelling, spaces and title case, since they are display names rather than field keys.

4. **Confirm the order.** The columns run from A to Q in the sequence the skill prescribes, beginning with `Year` and ending with `Method ID`.

5. **Check column L.** It should read `Fiat Value`. This is the only optional column, and the "Missing required column(s)" error does not list it. The skill still says to include the header so that the template stays aligned, and the cells under it may stay blank.